**Piped MCP listings no longer auto-approve servers**

Auto-approving and connecting to unapproved `.mcp.json` servers when output was piped is a behavior that Claude Code ended in version 2.1.154. After the change, `claude mcp list`/`get` reported those servers as `⏸ Pending approval`. A second MCP change in that release concerned what a stdio server's subprocess finds in its environment: it began receiving two entries, `CLAUDECODE=1` and `CLAUDE_CODE_SESSION_ID`.